**Decision guide: does the Message Batches API fit this workload?**

The Message Batches API (`/v1/messages/batches`) processes large volumes of Claude Messages requests asynchronously at a 50 percent discount. Five questions settle whether a workload belongs there.

**Can the answers wait?** Most batches finish in less than 1 hour, but processing might take up to 24 hours. Work that needs an immediate response is a poor match. Evaluations, data analysis and bulk content generation are good ones.

**Is the work made of Messages API requests?** If so, it can be batched. If it runs on Managed Agents, it cannot, since batch processing is not offered there.

**Which model does it use?** Any answer is fine. Batch processing covers all Claude models, so this question never rules batching out.

**Must the data be handled under zero data retention (ZDR)?** Then do not send it to `/v1/messages/batches`. The endpoint is not ZDR eligible: asynchronous processing requires storage, and data is retained for up to 29 days.

**Does the workload require HIPAA eligibility?** The Message Batches API is not HIPAA eligible, so a yes here also rules it out.

| Situation | Batch processing? |
| --- | --- |
| Messages requests, results can wait | Yes, on any Claude model |
| Managed Agents | Not available |
| ZDR required | Not eligible |
| HIPAA eligibility required | Not eligible |

A nightly job that writes product descriptions through Messages requests, with neither data handling requirement attached, passes all five questions and can be submitted as a batch.